`x-api-key` and `authorization: Bearer` are the two headers that carry credentials to the Admin API, Claude Platform's interface for managing an organization. A Console Admin API key (prefix `sk-ant-admin...`) can go in either header, and so can a personal key or service account key scoped to the organization. An access token with the `org:admin` scope goes in `authorization: Bearer`. Keys have limits: the service-account, federation-issuer and federation-rule endpoints accept only the token, and by default so do sensitive actions in a Claude Console organization.